A sales-operations developer needs an agent that turns quarterly figures into a spreadsheet and a slide deck, and has been stuffing file-format instructions into the system prompt. Claude Managed Agents offers prebuilt skills for this kind of output: `xlsx`, `docx`, `pptx` and `pdf`, each meant for jobs that produce that artifact. Skills are part of the agent config, alongside tools, model and system prompt. Here `xlsx` covers the spreadsheet and `pptx` covers the deck.

If the company also has a custom skill, say one for its house style of quarterly review, the config references it by `skill_id`. A session can have up to 500 skills, and that limit counts prebuilt and custom skills together. Two prebuilt skills plus one custom skill use three of the 500.